Reconnect replay in push mode is a known gap in the Model Context Protocol (MCP) Events extension (SEP-3415, created 2026-10-05). A client that reconnects with a stale cursor, its saved resume position, may receive a large backlog burst on the stream. Push has no protocol-level bound equivalent to `maxEvents` and `hasMore` in poll mode. SEP-3415 leaves the problem to TCP backpressure and server-side pacing, and notes that a credit-based flow control extension could be added later without breaking the existing protocol.